Cleanup day at a veterinary-scheduling software company: an engineer finds a Cloud Storage bucket that was retired last week and plans to delete it, since a newer bucket now takes the Claude records. The company serves Claude to clinics from its Google Cloud project.

The deletion has to wait. The company is a platform offering Enterprise Frontier Safeguards (EFS) on Claude Models on Google Cloud (Google managed). EFS is in beta, which Google Cloud calls Preview, and it stores retained prompts and responses in a bucket in the platform's own project. After a platform replaces a bucket or an encryption key, it must keep the old one working until it expires. Anthropic still needs the old bucket or key for the data already stored. The engineer therefore leaves the retired bucket in working order, and would treat a replaced key the same way.